A university's IT help desk hears from a lecturer whose course portal, which embeds Zoom video through a web SDK, looks sharp in Chrome but not in Safari on her Mac.

The HD video resolution guide in the partner-built Zoom plugin for Claude (anthropics/knowledge-work-plugins repository) covers this case. When HD fails in Safari, it gives the cause as missing support for SharedArrayBuffer, a browser feature that Zoom's web SDKs need for sending 720p video. The fix is to check that Safari is version 15.2 or later. That minimum applies on macOS, and on iOS the minimum is also 15.2.

The technician should ask for the lecturer's Safari version and have her update if it is older than 15.2. The guide adds that Safari may still have limitations.